The `cache_read_input_tokens` value is the evidence to check when pre-warming the Claude API prompt cache for extended-thinking traffic (`thinking.type: "enabled"`, accepted only on Claude 4.6 and earlier models and on Claude Mythos Preview). A pre-warm sent with `max_tokens: 0` has to leave that setting out, so it differs from the real requests. It may or may not still help, depending on where the model renders the thinking configuration, and Anthropic's docs don't state that location per model. Reading this value on the first real request shows whether the pre-warmed cache was hit.